**Q: In the Claude Desktop app I went into the Connector settings and found the switch for Claude in Chrome, but it isn't active. What am I supposed to do with that?**

Restart or update Claude Desktop. That is the fix when the Claude in Chrome toggle isn't active in the Connector settings of the desktop app.

If the wider problem is that the Claude in Chrome extension won't connect to Claude Desktop, the starting point is to restart or update the Chrome extension. The inactive toggle is the specific sign that the desktop app itself needs a restart or an update.